The head of brand at a travel company keeps seeing designs weeks after they were written, when breaking a style rule is already baked in. He wants his rules to count earlier. In the Design stage of Anthropic's AI-native SDLC playbook (August 21, 2026), the live policy is read and applied while the spec is written, instead of being discovered in a later review. The organization writes its brand, security, compliance and UX policies as skills, and those skills act as constraints when Claude produces `spec.md`, the requirements and design document.

The record is kept in version control: the spec, the prompt that produced it, and the skill versions in force are all logged. The product owner signs off the spec and routes each flagged concern to the named policy owner, so a brand conflict would come to him before engineering sees the spec.